**Q: Got an `anthropic_access` event. Which field says what request was viewed?**

Read `resource_details.id`. An `anthropic_access` event is the Access Transparency record, delivered on your Compliance API Activity Feed, of a human at Anthropic viewing your covered content. Its `resource_details.id` field holds the message ID of the viewed request, in the form `msg_...`. This is the same value that the Claude Messages API returns in the `id` field of every response body.

The relevant part of an event looks like this:

```json
"resource_details": { "type": "message", "id": "msg_0ExampleExampleExample" }
```

The event's top-level `id` is a different value, an activity ID such as `activity_01AbCdEfGhJkMnPqRsTuVwXy`, so take care to read the nested one.